**Q: I want to test my authorization server against real workload authorization grants this week. Can I just start, and what happens to the session data?**

You need access first. Workload authorization grants, the signed JWTs that let agents in Claude Managed Agents obtain tokens for your MCP server, are in beta on the Claude API. Submit the form at https://claude.com/form/workload-authorization-grants to test your server. The Managed Agents beta header is `managed-agents-2026-04-01`.

As for data, the feature isn't eligible for zero data retention (ZDR). The single exception is self-hosted Managed Agents under Legacy ZDR. Sessions are stateful resources, so a transcript from a test run persists until you delete it.